Running the Claude for Office add-in only on documents with approved sensitivity labels means everything else has to be refused by default, including files with no label. In `access_policies`, that switch to default-deny happens per combination of action and resource type, such as `addin.access` with `open_file`. Once it happens, a file passes only if it matches the identifiers of an allowing statement, and it is still blocked if a `deny` matches it too. The trigger is the first statement with `"effect": "allow"` written for that combination.